**A teammate told me that file support in Claude Managed Agents is generally available and only works on the first-party Claude API. Is that right?**

Neither part is correct. Claude Managed Agents is still in beta, under the beta header `managed-agents-2026-04-01`. Its file support, which lets an agent read and process files placed in the session's sandbox, is listed on four platforms, each with beta status:

- Claude API
- Amazon Bedrock
- Claude Platform on AWS
- Claude Models on Google Cloud (Anthropic managed)

One platform difference matters when you port code. The usual flow uploads files through the Files API and mounts them in the session, but sessions on Amazon Bedrock get their files without the Files API.